A pull request subscribed to Code Review with `@claude review always` can be unsubscribed without triggering one more review. Claude Code 2.1.307 added a way to do this, and it accepts three wordings. Ending the command with `off` or with `pause` works, and the form that the changelog lists first is `@claude review stop`.